A tech lead inherits an Android app for real-estate video tours and finds calls to the Zoom video library scattered through five different screens. She needs a rule to give her team about where that code belongs before they refactor.

The partner-built Zoom plugin for Claude, in Anthropic's knowledge-work-plugins GitHub repository, states one in its Android Video SDK design guidance: "Keep SDK calls in a session controller or ViewModel boundary." The session controller or ViewModel is the component that sits between the Android UI layer and the Zoom Video SDK. In the plugin's architecture, the UI calls this component, and this component calls both the SDK and the Token API. For her refactor, each screen's direct SDK call moves into the controller, and the screens call the controller instead. Information still reaches the screens from the SDK through participant and media events.